**Q: Stripe, year-end contractor totals. Which payouts count?**

Transfers to external accounts count, meaning payouts to contractors. That is the instruction Claude gets from the tax-season-organizer skill in Anthropic's Small Business plugin when it runs year-end mode, the path that gathers contractor payments for 1099 prep. Stripe payouts to the business's own bank account are excluded.

Three fields are captured from the remaining transfers:

- the recipient's name or ID
- the total transferred to each recipient for the year
- the payment description or metadata

The description or metadata is there to confirm that the payments were for services.